A paralegal set up a daily check on upcoming product releases on Monday, and by Thursday she is puzzled that no report has appeared on its own. Nothing is broken. She is using the launch-watcher agent from the product-legal plugin in Anthropic's claude-for-legal repository, and its file notes that Claude Code agents do not self-schedule.

The agent is meant to run daily, but someone or something has to invoke it. The file suggests setting a morning reminder, which can be a calendar block, a cron job or a team ritual. Each time it runs, the launch-watcher pulls tickets from the Jira or Linear launch tracker whose launch dates fall in the next 30 days, then filters them for the ones that likely need legal review.